The `betas` argument of `client.beta.messages.create` in the Anthropic Python SDK is where image output from Model Context Protocol (MCP) tools gets enabled for the MCP connector (beta). Set it to `mcp-client-2026-11-21`, define the server in `mcp_servers`, and add an `mcp_toolset` with the same server name. Swap in the URL and token of a server that can draw charts, and pick one you trust, because Claude gets its images before your code can check them.

```python
import anthropic

client = anthropic.Anthropic()

response = client.beta.messages.create(
    model="claude-opus-5-6",
    max_tokens=4096,
    messages=[{"role": "user", "content": "Chart our revenue by quarter."}],
    mcp_servers=[
        {
            "type": "url",
            "url": "https://example-server.modelcontextprotocol.io/sse",
            "name": "example-mcp",
            "authorization_token": "YOUR_TOKEN",
        }
    ],
    tools=[{"type": "mcp_toolset", "mcp_server_name": "example-mcp"}],
    betas=["mcp-client-2026-11-21"],
)

print(response)
```